# Troubleshooting: the gateway token doesn't arrive on the Amazon Bedrock route

**Situation.** Claude Code is routed to Amazon Bedrock through an LLM gateway (your organization's proxy to the model provider). The gateway issues its own token, you set that token in `ANTHROPIC_AUTH_TOKEN`, and the gateway receives either no `Authorization` header or the wrong one.

**Start from the expected configuration.** In Bash or Zsh the Bedrock route needs these three exports:

```bash
export ANTHROPIC_BEDROCK_BASE_URL=https://llm-gateway.example.com/bedrock
export CLAUDE_CODE_SKIP_BEDROCK_AUTH=1
export CLAUDE_CODE_USE_BEDROCK=1
```

PowerShell takes the same names in the `$env:NAME = "value"` form. `ANTHROPIC_AUTH_TOKEN` is added after the block, and Claude Code sends its value as `Authorization: Bearer`.

**Cause 1: the skip-auth variable is missing.** If `CLAUDE_CODE_SKIP_BEDROCK_AUTH` isn't set, Claude Code strips the `Authorization` header that your token would add. Moving the token to an `apiKeyHelper` command or to `ANTHROPIC_CUSTOM_HEADERS` doesn't get around this, since an `Authorization` header from either of those is removed as well. Set the variable. The same rule holds for Google Cloud's Agent Platform and Claude Platform on AWS with their own skip-auth variables.

**Cause 2: a Bedrock API key is in the environment.** `AWS_BEARER_TOKEN_BEDROCK` holds an Amazon Bedrock API key. When it has a value, that key becomes the `Authorization` header and displaces the gateway token, and `CLAUDE_CODE_SKIP_BEDROCK_AUTH` does not prevent the swap. Unset it whenever the gateway issues the credential.

**Cause 3: the gateway wants another format.** Some gateways read the credential from a different header or use a scheme other than Bearer. Supply it through `ANTHROPIC_CUSTOM_HEADERS` in that case, and leave the skip-auth variable on.

**Confirm.** Run `/status` in Claude Code and look for `Bedrock base URL` and `AWS auth skipped`.